At exam time, a language school grades essays by calling `claude-opus-5-6` directly. Its lesson-drill agent, which runs on `claude-haiku-5-5` and occasionally consults that same Opus model, starts producing drills with no expert input, and no HTTP errors appear.

The consultation is Claude's advisor tool (beta, header `advisor-tool-2026-03-01`), with Haiku as executor and Opus as advisor. Advisor calls draw on the same per-model rate-limit bucket as direct calls to the advisor model, so essay grading and drill advice compete for one allowance.

The two roles report throttling differently. A rate-limited advisor yields `error_code: "too_many_requests"` inside the `advisor_tool_result` block, and the executor finishes without further advice. A rate-limited executor fails the whole request with HTTP 429. The school's monitoring therefore needs two checks: HTTP 429 for `claude-haiku-5-5`, and the error code in the response content for `claude-opus-5-6`.